A developer at a tutoring company has two requests on his desk: text from lessons already saved as files, and text from lessons while they are happening in a meeting. He assumes one part of the Zoom plugin for Claude handles both.

The plugin's `scribe` skill, the reference for Zoom AI Services Scribe, splits them with a routing guardrail. It tells Claude to route uploaded or stored media that needs transcribing into text to `scribe` first. Live meeting media without file-based upload or batch jobs goes to the `rtms` skill, which handles real-time live transcripts and media.

Two other skills can be chained alongside. The `rest-api` skill supplies the Zoom REST API inventory for AI Services paths. The `webhooks` skill is optional, for webhook signature patterns or generic HMAC receiver hardening. His saved lessons therefore go to `scribe`, and the live ones go to `rtms`.